**`output_format=Model` versus `output_format={...}`**

`output_format=Model`, the helper form, keeps working as written in the `anthropic` Python SDK 1.x. `output_format={...}`, where the structured-output format is a raw dict, breaks and moves to `output_config`. The move applies to every Claude API call that passes a raw dict, helper methods included.

```python
output_format=Model              # helper form: untouched
output_format={...}              # raw dict: breaks
output_config={"format": ...}    # replacement for the raw dict
```